Entries in `CMA_MCP__ALLOWED_HOSTNAMES`, the `mcp` lists and any other setting you trimmed are the last thing to return when rolling self-hosted Claude Managed Agents back to a release with workload authorization grants (beta). The removed entries are the hosts of `wag` vault credentials and authorization servers. Before putting them back, set `agent_identity.wag` and replace missing or changed credentials. If you restored from a backup, also repeat the deletions made after it and stop again any agent access that you had stopped.